Claude Duet opens access in waves during its research preview. Invitations go out to people gradually, so putting your name on the waitlist doesn't guarantee a specific date for getting in. The product, a version of Claude that you message like a person and that works in your connected apps, can also change its features while the preview lasts. The waitlist serves users on Pro, Max, and Ultra plans in the US, India, Indonesia, Brazil, and Japan.